### Show me a whole script, please

*I learn by running things. What does a complete Python call look like where Claude can reason first but my terminal shows only the final answer?*

This script uses the Anthropic Python SDK with adaptive thinking, the mode in which Claude determines whether to think and for how long:

```python
import anthropic

client = anthropic.Anthropic()

prompt = "Two cron jobs overwrite the same file at midnight. How do I stop that?"

response = client.messages.create(
    model="claude-opus-5-6",
    max_tokens=16000,
    thinking={"type": "adaptive"},
    messages=[{"role": "user", "content": prompt}],
)

for block in response.content:
    if block.type == "text":
        print(block.text)
```

`response.content` holds the blocks of the response. The loop checks `block.type` and prints `block.text` only when the type is `"text"`, so it runs correctly whether or not Claude produced a thinking block for this request.